The ZipRecruiter plugin for Claude searches for jobs by job title or by location, and a location search can cover jobs near the user. After a search, the results can be narrowed by salary, by distance, by remote or work from home status, by part time or full time hours, and by the date the job was posted.